**`cleanupPeriodDays` and Claude Desktop or Cowork sessions**

`cleanupPeriodDays` sets Claude Code's retention period for session transcripts, but by default it does not remove one group of them. Transcripts of sessions that were started or last continued in Claude Desktop or Cowork are kept past the period, whatever value the key has outside managed settings. The exemption has limits: in some cases, such as under the HIPAA configuration, the period still applies to these transcripts.